**Which tools in the Numbers Game – Square plugin relate to the booking work itself: summaries, payouts, checking totals?**

Seven of the 24 tools in Numbers Game – Square, listed in the Claude marketplace as NumbersGame MCP Square, deal with period summaries, payouts and tie-out:

```
square_propose_period_summary
square_book_period_summary
square_reverse_period_summary
square_list_payouts
square_get_payout_breakdown
square_book_payout
square_tie_out
```

Three names refer to period summaries, three to payouts and one to tie-out. The plugin books a month's sales as a summary journal per Square location, matches each Square payout to the bank while recording its processing fees, and ties out, which means comparing Square's totals with what was booked and showing what was held back and why.